Checking on work in progress and collecting its output after it finishes both need an identifier to ask about. In the Model Context Protocol (MCP) design accepted as SEP-1686 (created 2025-10-20), that identifier is the task ID, which belongs to the task primitive. State and results do not stay available forever: once a task has completed, queries work only for as long as the server-defined duration allows. The feature shipped as experimental in the `2025-11-25` specification.